A key left exported from earlier Claude API work changes which credentials Terraform uses. Even after a successful `ant auth login`, the beta Anthropic Terraform provider prefers the variable to the saved profile, since its credential lookup order puts `ANTHROPIC_API_KEY` and `ANTHROPIC_AUTH_TOKEN` ahead of a login. If the login is what you want, clear the variable before planning. For a shell that exports the API key, the sequence is:

```bash
unset ANTHROPIC_API_KEY
terraform plan
```

Use `unset ANTHROPIC_AUTH_TOKEN` when the token variable is the exported one.